**Q: How long does Sealed Safety Data sit in our Google Cloud Storage bucket, and do I need a cleanup job?**

The bucket's own lifecycle rules handle that deletion. With Enterprise Frontier Safeguards (EFS, in beta), customer-owned storage holds a workspace's Sealed Safety Data in a bucket in your cloud account. On Google Cloud Storage, removal happens in two stages: each object of Sealed Safety Data is deleted after it is 28 days old, and it is permanently removed at least a day after that.

The second interval is a minimum, so don't count on permanent removal at an exact hour. Related organization policies have to fit the setup too: `constraints/storage.softDeletePolicySeconds` must allow 0, and `constraints/storage.retentionPolicySeconds` must not apply to the project.